**Q: How does Claude Managed Agents know which tool call my result belongs to? TypeScript SDK.**

Through `custom_tool_use_id`. When you answer a custom tool call, set that field on the `user.custom_tool_result` event to the `id` of the `agent.custom_tool_use` event you're responding to. The output itself goes in `content`, an array of blocks, and a structured result can be serialized into a text block:

```ts
await client.beta.sessions.events.send(session.id, {
  events: [{
    type: 'user.custom_tool_result',
    custom_tool_use_id: event.id, // id of the agent.custom_tool_use event
    content: [{ type: 'text', text: JSON.stringify(result) }],
  }],
})
```

Here `event` is the tool-use event read from the session's stream, and `result` is what your own call returned. Execute directly only when `event.evaluated_permission` is `'allow'`.